**Q: I'm new to Zoom's permissions. What can an app do with Contact Center inboxes, and which scopes are involved?**

Zoom's classic OAuth scopes are named permissions, each associated with a set of APIs. The Zoom plugin for Claude keeps a reference of them, and it shows two for inboxes.

`contact_center_inbox:read:admin` covers viewing: listing inboxes, getting an inbox, listing an inbox's messages, listing an account's inbox messages and getting the inbox email notification list.

`contact_center_inbox:write:admin` covers changes: creating and updating an inbox, deleting inboxes and updating an inbox email notification. Message deletion also belongs to the write scope, through three APIs: Delete an inbox message, Delete inbox messages and Delete an inbox's messages.